A hotel group is rewriting its PHP concierge bot in Go. The old code marked each city-guide lookup for caching by adding a key to the result array, and the porting engineer finds no equivalent spot in the new language.

Placement of `cache_control`, the prompt caching marker, differs among the Claude SDK tool runners (beta). PHP sets it on the `tool_result` block itself, using a hand-built result sent through `pushMessages()`. Ruby also targets the `tool_result` block, by editing `runner.params[:messages].last`. Go and Java currently allow it only on the inner content blocks that the tool returns, not on the outer block.

So the Go handler carries the setting:

```go
OfText: &anthropic.BetaTextBlockParam{
	Text:         cityGuide,
	CacheControl: anthropic.NewBetaCacheControlEphemeralParam(),
},
```

That field belongs to the returned `anthropic.BetaToolResultBlockParamContentUnion`. A Java port would return `BetaToolResultBlockParam.Content.ofBlocks()` content with `cacheControl` on the text block.